**Adam Seligman on Claude Sonnet and Claude Code**

Adam Seligman, Chief Technology Officer of Workato, named two Anthropic offerings when describing the effect on his company's staff. In Anthropic's Workato case study he said: "Claude Sonnet and Claude Code have really changed the way every employee works, from more seamlessly engaging customers to how we deliver new products." The remark accompanies the account of Workato's internal adoption of Claude.